A chemist has Claude run code on her MacBook, and a step that she expected to work stops with `Operation not permitted`. She checks her folder permissions and finds nothing wrong.

The error can come from the sandbox, the restricted environment in which Claude Science (beta) runs code when she uses **Run directly on this Mac** or remote control. To help protect the Mac, this sandbox blocks some file names that Mac apps use. A clone, an install or a workflow that touches one of those names can fail with that message.

The fix depends on what failed. For a `git clone` that stops at a Mac app, she asks Claude to fetch the repository without the app. For a package that `pip` can't install, she asks Claude to use its packages tool. For Snakemake, she uses a project folder whose name doesn't end in `.app`.